Packages installed and an empty `src/index.ts` open, Lucía is ready to give Claude for Desktop a tool for checking conditions before her hiking group's trips. She has been guessing at import paths, and her editor underlines each attempt.

She is writing a Model Context Protocol (MCP) server, a program that exposes tools a model can call. For the TypeScript MCP SDK 2.0.0 or higher on Node.js 24 or higher, the MCP server quickstart starts the file with three imports:

```typescript
import { McpServer } from "@modelcontextprotocol/server";
import { serveStdio } from "@modelcontextprotocol/server/stdio";
import * as z from "zod/v4";
```

`McpServer` comes from the root of `@modelcontextprotocol/server`, and `serveStdio` comes from its `/stdio` subpath. Zod is imported as the namespace `z` from `zod/v4`, and the quickstart later uses it to define output schemas, which tell clients what shape of data a tool returns. Both packages install with `npm install @modelcontextprotocol/server zod`.